**Quick check before I list our dependencies: Claude Code Action is MIT-licensed, yes?**

Yes. Claude Code Action, the general-purpose Claude Code action for GitHub pull requests and issues kept in the anthropics/claude-code-action repository, is licensed under the MIT License. The project's README states this directly: "This project is licensed under the MIT License—see the LICENSE file for details." For your dependency list, record MIT as the license, and consult the LICENSE file in the repository for the details.